The procurement manager at a manufacturing firm hears that the security team is planning an overhaul of the company's encryption. He assumes it is purely an engineering job, since his own work is buying software and equipment from outside companies.

Anthropic's Michael Moore gives him a part in it. In "Seven security projects for defenders to start now," published December 18, 2026, the Anthropic Cybersecurity Lead advises security teams to ask their vendors for their post-quantum migration timelines. His reason is direct: "Much of your cryptography lives in products you buy." Post-quantum cryptography (PQC) migration is the move to NIST's post-quantum standards, and Moore's recommended inventory covers suppliers along with applications and infrastructure. The procurement manager can help by putting the timeline question to each vendor and passing the answers to whoever owns the migration.